Five IAM actions in the `aws-external-anthropic` namespace govern the workspace routes of Claude Platform on AWS:

| Action | Route |
| --- | --- |
| `CreateWorkspace` | `POST /v1/organizations/workspaces` |
| `GetWorkspace` | `GET /v1/organizations/workspaces/{id}` |
| `ListWorkspaces` | `GET /v1/organizations/workspaces` |
| `UpdateWorkspace` | `POST /v1/organizations/workspaces/{id}` |
| `ArchiveWorkspace` | `POST /v1/organizations/workspaces/{id}/archive` |

Both `GET` routes are covered by a `Get` or `List` action, while the three `POST` routes map to the create, update, and archive actions.